`ant auth status` is the inspection command for credentials in `ant`, Anthropic's CLI for the Claude API. It shows what the active token carries, including its OAuth scopes. That makes it useful after requesting a privileged scope such as `org:admin`, which the server grants only when the user's role has it.

```sh
ant auth status
```